**Placing needed and unneeded submodules in a Claude Code marketplace**

To have users receive a git submodule that your plugin depends on, nest it within the plugin's own directory, and leave unrelated submodules elsewhere in the repository. The layout works because Claude Code fetches the submodules found under the plugin's directory, along with one that encloses it. That rule holds in v2.1.295 or later for a marketplace plugin kept in a subdirectory, such as `plugins/my-first-plugin`.